A developer looking for the Zoom Phone API and webhook migration timeline finds it in `references/deprecations-and-migrations.md`, while the call handling admin API is treated in `references/call-handling-patterns.md`. CRM sample validation has its own file, `references/crm-sample-validation.md`. Two documents handle Smart Embed lifecycle and events: `references/smart-embed-event-contract.md` and `examples/smart-embed-postmessage-bridge.md`. For OAuth and app setup, the files are `environment-variables.md` and `SKILL.md`. This topic-to-file mapping is recorded in the source map of the Zoom Phone skill, part of the partner-built Zoom plugin for Claude in the GitHub repository anthropics/knowledge-work-plugins.